Calls such as privilege status, the strength of an objection, a read on the merits or a significance tag need review by a licensed attorney qualified in the relevant jurisdiction or area. The Litigation Counsel Plugin (litigation-legal) in Anthropic's claude-for-legal repository calls that reviewer the SME, or subject-matter expert. Its README describes the flag for these calls as "Used liberally" and wants it on all judgment-heavy content. The flag takes this form:

```
[SME VERIFY: specific judgment call]
```